**`permissions.additionalDirectories` and network shares in Claude Code**

`permissions.additionalDirectories` is a Claude Code setting that passes extra working directories at startup, but a network path listed there isn't added in v2.1.257 and later. Remove such an entry from the settings file that lists it. On macOS or Linux, the way to work with a network share is to mount it at a local path and add that local path in place of the network one.